Carrying an internal investigation from intake to final memo involves keeping a privileged log, processing documents to find the needles that matter, tracking which sources have been covered, answering questions against the log, drafting the memo and writing summaries for different audiences. Anthropic's claude-for-legal repository on GitHub gathers these tasks into one shared reference framework, the internal-investigation skill of its employment-legal (Employment Counsel) plugin.